A missing summary doesn't have to stop a conversation on the Claude API. One option is to carry on without it. The other is to try again, giving the call more room or sending fewer messages, whichever the returned `stop_reason` points to. These are the recovery paths when an on-demand compaction request, part of the `compact-2026-09-04` beta, comes back without its `compaction` block.